Zoom Video SDK sessions do not share the lifecycle of Zoom Meetings, according to the cloud recording note in the Zoom plugin for Claude. The note adds that some requests for "recording" are actually a way of saying "I want media output". Its wording is limited to some requests, not all of them. The plugin is part of the `partner-built` folder in Anthropic's knowledge-work-plugins GitHub repository, and the note is one of its Video SDK Linux examples.